`allowed_domains`, `blocked_domains`, `max_content_tokens`, and `user_location` configure web search and web fetch in Claude Managed Agents (beta), and they are the same fields found in the Messages API. Their placement differs. Instead of appearing on every request, they are set once on the `web_search` and `web_fetch` entries of the agent toolset's `configs` array. Java and PHP spell them in camel case, such as `allowedDomains`, while C# and Go use forms such as `AllowedDomains`.